Each scheduled deployment in Claude Managed Agents (beta) is pinned to a single version of its agent. The deployment starts sessions on its cron schedule with that version and keeps it even when the agent changes. To advance it, update the deployment and pass the same agent ID again in `agent`, which the C# and Go SDKs spell `Agent`. The ID is identical to the one already in use, yet sending it moves the deployment to the agent's latest version.